**Reviewing a teammate's PR. Their Claude federation rule uses `applies_to_all_workspaces` "to keep it simple" and sets `audience` too. Should I approve?**

Ask two questions first. Does this rule have to apply to every workspace in the organization? If not, `workspace_id` is the preferred choice for a Workload Identity Federation rule on the Claude API. With Anthropic's Terraform provider, the line inside `anthropic_federation_rule` can reference the workspace resource:

```hcl
workspace_id = anthropic_workspace.research.id
```

Second, do the workloads mint their identity tokens with a custom audience? That is the only case in which `audience` should be set. When the answer is no, have your teammate remove the field from the rule.